Mei founded a training business and has a few sentences written down about a workshop for HR managers. She knows whom she wants to reach and whom she wants to leave out, but she has never turned such notes into a structured LinkedIn campaign.

A short brief is the starting point for `linkedin-campaign-build`, a skill in the LinkedIn Ads Skills by PaidSync.ai plugin for Claude. From that brief, the skill plans a complete LinkedIn campaign. The plan includes the campaign group and the objective. It also includes targeting by job title, function, seniority, company and industry, together with exclusions and the audience size.

For Mei, the people she wants to reach belong in those five targeting dimensions, and the people she wants to skip belong in the exclusions. The plugin's listing says its skills ask for approval before any change.